**Q: New to the Claude Agent SDK. I just want to send one prompt, get a result and exit. Do I need to learn all the session stuff first?**

Not for that. A one-shot task, meaning a single prompt with no follow-up, needs nothing extra. One `query()` call handles it.

A session is the conversation history the SDK accumulates while the agent works, and managing it only becomes your concern when you send several prompts that should share context. An example is asking the agent to analyze a module and then, in a second prompt, asking it to refactor that same module based on what it found. If your script never sends a second prompt that depends on the first, skip session options entirely.